**I lost a token that's stored in a Claude Tag Bundle credential. It must be sitting in the Activity Feed event from when we added it, right?**

It isn't. The Activity Feed's credential events (`ccr_agent_proxy_credential_*`) and rule events (`ccr_agent_proxy_rule_*`) for Claude Tag never hold a secret. They also never hold the text of a path prefix or path pattern. A rule is either a domain entry or the hosts and paths that get a Bundle credential, and its event gives only the number of path patterns, in `path_pattern_count`.

For current path text, read the domain entry or the credential. A read-only credential's paths appear only in claude.ai. The Claude Tag API is in beta and available to Claude Enterprise organizations only.